The tax-season-organizer skill in Anthropic's small-business plugin lays out its estimate method in gotchas.md. Net profit is gross revenue minus expenses. Self-employment (SE) tax is net profit × 92.35% × 15.3%. Half of the SE tax is deductible, so adjusted net is net profit minus that half. The federal tax estimate is adjusted net times the bracket rate, which is 22% in the file's made-up worked example. The total is the SE tax plus the federal tax estimate.